A planetarium's evening shows are queued in a desktop projection scheduler. The intern automating it has drawn a whiteboard flowchart with a dozen boxes and cannot tell which parts should repeat.

Computer use on the Claude API (`computer_toolset_20260801`, with a model such as `claude-opus-5-6`) follows four steps:

1. The application sends the toolset in `tools`, along with a prompt such as "Queue tonight's three shows."
2. Claude judges whether acting on the desktop helps and, if so, replies with member tool calls like `screenshot` or `left_click`.
3. The application runs those calls in order and returns a `tool_result` for each.
4. Claude studies the results, then either requests more actions, which leads back to step 3, or replies in text.

The repeating part is steps 3 and 4. Cycling through them with no user input is called the "agent loop".